Cloudflare's cloudflared serves as the connector in the stack you run for MCP tunnels on Claude Platform (research preview). This open-source program initiates the outbound-only connections from your network to the tunnel edge, the Cloudflare servers at the far end. It then carries encrypted traffic between that edge and the proxy, which routes requests to your MCP servers. Its aliases are the outbound connector and the tunnel connector. It is not related to a Managed Agent.